**I wrote a `SKILL.md` for my Claude Agent SDK app. Now I have to register it in code somewhere, right?**

No registration step exists. Once the `SKILL.md` file is in place, for example at `.claude/skills/security-check/SKILL.md`, the skill is available through the Claude Agent SDK, provided the `user` and `project` setting sources are loaded, as they are with default `query()` options.

The skill can then run in two ways. Claude invokes it by itself when a request matches the skill's `description`, so a skill described as "Run a security vulnerability scan" can be picked up by a request to check the project for security issues. You can also dispatch it directly by sending `/<name>` as the prompt, which here means `/security-check`.